**Starting Claude Code from the repository root: skills in scope**

A Claude Code session launched at the repository root has the root's skills in scope, plus the skills of any subdirectory Claude touches while the session runs. Skills are on-demand instructions stored in a directory's `.claude/skills/` folder. Since each newly touched subdirectory can contribute more of them, the total in a large codebase can accumulate into the hundreds.